Calling `anthropic.File(reader, fileName, contentType)` in the Anthropic Go SDK wraps a reader with an explicit file name and content type for a multipart upload to the Claude API. The reader need not come from the filesystem. One built in memory with `strings.NewReader()` works the same way, and the wrapped value goes in the `File` field of `anthropic.FileUploadParams`.

```go
fileMetadata, err := client.Files.Upload(context.TODO(), anthropic.FileUploadParams{
	File: anthropic.File(strings.NewReader("my file contents"), "custom-name.json", "application/json"),
})
if err != nil {
	panic(err)
}
fmt.Println(fileMetadata.ID)
```